**Q: We use fast mode on the Claude API. If a request gets refused and falls back to another model, what rate applies, and can I keep the retry at normal prices?**

Under server-side fallback, the beta feature that retries a refused request on another model, any attempt that runs in fast mode is billed according to Fast mode pricing.

You can opt a fallback attempt out. On that model's entry in the request's `fallbacks` list, set `speed` to `null`:

```json
"speed": null
```

The attempt for that entry then runs at standard speed and is charged at standard prices. Because the setting lives on an individual entry, you choose which of your listed fallback models it applies to.